**Two form panels, two places in the request**

In a no-code chatbot builder, customers fill in one panel with their tool server's address and token, and another with checkboxes for the tools Claude may call. The developer has to map both panels onto a Messages API request.

Claude's MCP connector (beta) connects to remote Model Context Protocol servers, and its current format divides the data the same way. An `mcp_servers` entry carries connection details such as `"type": "url"`, `url`, `name` and `authorization_token`, and has no `tool_configuration`. Tool settings go in `tools` as an MCPToolset object:

```json
{
  "mcp_servers": [
    {
      "type": "url",
      "url": "https://mcp.example.com/sse",
      "name": "example-mcp",
      "authorization_token": "YOUR_TOKEN"
    }
  ],
  "tools": [
    {"type": "mcp_toolset", "mcp_server_name": "example-mcp"}
  ]
}
```

The toolset's `mcp_server_name` matches the server's `name`, which ties the two halves together. The checkbox values belong in that toolset's `default_config` and `configs` fields. The request also needs a beta header such as `mcp-client-2025-11-20`.